**Caching part of a mod's model request**

A Claude Code mod (an extension that hooks Claude Code events) may want the opening portion of its model request cached. Version 2.1.292, released October 6, 2026, allowed this: the mod supplies `system` and `prompt` as blocks of text and flags the block where caching should end, and the request is cached up to it. The call that accepts these blocks is `$.model.complete`, and the flag on the block is:

```
cache: true
```